**Worked example: presenting a quarterly estimate with tax-prep**

The tax-prep skill in Anthropic's small-business plugin gives a sample result for a business called Okonkwo Mechanical:

> "Q3 estimate: USD 7,240, due September 15. Built on USD 92,000 YTD net through the June close. Assumes a 22% bracket and sole proprietorship — confirm both with your accountant."

**Where the number comes from.** The USD 92,000 of year-to-date net income is tied to the June close. The skill forbids Claude from calculating a tax figure on unreconciled books, which is the whole reason it works as a chain: books are closed first, and tax materials follow.

**What the number rests on.** The sample names a bracket and a business type. Claude is told to hide no assumption, so excluded state taxes and deductions not applied also have to be listed. The full list gives the accountant the levers to adjust the figure.

**How it is shown.** Under the default output, the packet cover is an HTML page in the house style. It would begin with the not-tax-advice line, and USD 7,240 with its September 15 due date would be the lead stat tile. The assumptions table and the accountant checklist rows belong on the same page, while the packet documents stay in their own formats.

**What comes next.** The natural follow-up is "cash forecast", since `cash-flow-snapshot` shows whether the estimated payment clears on its due date. Two nearby offers are "close the month" (`/close-month`), which keeps next quarter's estimate on reconciled numbers, and "build me a report" (`report-builder`), which tracks the tax set-aside over time. Claude should make three offers at most and skip any that the owner already declined in the session.